Teams that use both Salesforce and Slack do not need to connect the two services to Claude one at a time for Salesforce's plugin to work. The connectors for both come packaged inside Salesforce in Claude, alongside its sales skills. Salesforce built the plugin, which is currently a beta for organizations on any paid Claude plan that have been approved through Salesforce's beta sign-up.